**Leaving a Claude Console Workspace's rate limits unset**

Requests from a Claude Console Workspace with no rate limits of its own are not unlimited. For each request, Anthropic checks every limiter that applies, whether it belongs to the Workspace or to the organization that contains it. With nothing configured on the Workspace, the limiter that remains in force is the Organization limit.